**`limit_usd` and `previous_limit_usd` on a workspace spend limit update**

`limit_usd` and `previous_limit_usd` are the two amount fields of the `workspace_spend_limit_updated` activity in the Claude Compliance API feed (`GET /v1/compliance/activities`). That activity marks a change to a workspace-level API spend limit. `limit_usd` gives the spend limit threshold after the change, while `previous_limit_usd` gives the threshold before it. Both are expressed in USD cents. Each field is optional, and each can hold either a number or null.